Project tag reports in Claude Enterprise (beta) follow the timing of usage. A project tag is a label on a claude.ai project, such as `cost_code` set to `CC-4410`. When usage occurs, it counts toward the value that the project had right then. If the project later receives a different value for that tag key, the earlier usage still counts toward the value it was incurred under.